# Troubleshooting: a prompt blocked by a Claude Code hook is still visible

**Symptom 1: the block message repeats the prompt.** A `UserPromptSubmit` hook, which runs when a prompt is submitted and before Claude processes it, rejects a prompt. The message on screen finishes with `Original prompt:` followed by the submitted text.

This is the default. To omit the text, have the hook print JSON with `suppressOriginalPrompt` set to `true` inside `hookSpecificOutput`:

```json
{
  "decision": "block",
  "reason": "Explanation for decision",
  "hookSpecificOutput": {
    "hookEventName": "UserPromptSubmit",
    "suppressOriginalPrompt": true
  }
}
```

The field works for both blocking methods. A hook that exits with code 2 instead of returning `decision: "block"` can print it as well.

**Symptom 2: the flag is set, yet the prompt turns up in local files.** This is also expected. The flag changes the block message only. With or without it, a blocked prompt can still be written to files such as the session transcript and the prompt history, so a blocking hook is no way to keep a secret off disk. Limiting or removing those files is a separate task of managing Claude Code's local data.

**Symptom 3: a script's stderr appears when a slash command is refused.** Check for a hook on `UserPromptExpansion`, the event that runs when a typed command expands into a prompt. When such a hook blocks by exiting 2, Claude Code displays its stderr text in the block message, exactly as it displays `reason`. The JSON route is `decision: "block"`, which stops the expansion, with a `reason` for the user. Leaving `decision` out lets the command go ahead, and `additionalContext` passes a string to Claude alongside the expanded prompt.